Stop sequences, an output format and a forced tool choice have no effect on a call whose only job is to summarize a conversation, so the Claude API rejects them there. Code that reuses its normal request parameters must strip `stop_sequences`, `output_config.format`, and any `tool_choice` whose type is `any` or `tool`. It must drop `context_management` as well, since that field cannot share a request with this feature. The feature is on-demand compaction, in beta with the `compact-2026-09-04` header.